Priya builds an internal plugin for her logistics company's dispatch team. The dispatchers copy shipment statuses from a web service into their chats by hand, and she wants Claude to fetch them directly.

If that service is offered as a remote MCP (Model Context Protocol) server, her plugin can bring it along. In Claude Desktop on 3P, a plugin declares remote MCP servers in its `.mcp.json` file, and the app displays each declared server as a connector. Claude can then use the server in any task, chat or Code session that loads the plugin.

This holds when the plugin comes from one of the organization's marketplaces, and also when a user added the plugin. Plugins in the `org-plugins/` directory declare their servers through a separate procedure, so Priya should first confirm which kind of plugin hers is.